**What Managed Agents agents gained in Foundry SDK 0.6.0**

Developers who work with Managed Agents through Anthropic's TypeScript Foundry SDK got one API addition for agents on 2026-10-14. The release of that date, version 0.6.0, added `execution_identity` to agents. Earlier versions of the SDK, such as 0.5.0 from 2026-09-28, predate the addition, so 0.6.0 is the version where `execution_identity` first appeared.